**Q: I'm new to this and a bit lost. In the Claude Academy course "Introduction to Model Context Protocol", `mcp_client.py` talks about a "client" and a "session". Are those two names for one thing?**

They are two separate components, and together they make up the client side in `mcp_client.py`. The Client Session is the actual connection to the Model Context Protocol (MCP) server. You don't write it, because it comes with the MCP Python SDK. The MCP Client is a custom class that you author yourself, and its purpose is to make the session easier to use. A quick way to tell them apart is ownership: the SDK supplies the session, and the developer supplies the class wrapped around it.